**The project-level starting mode that has no effect**

Priyanka leads a small team and wants new Claude conversations in their repository to begin in plan mode. She set the starting mode in the project's workspace settings, but new conversations do not follow it. A colleague who works over SSH asks where he should put the value.

The setting involved is `claudeCode.initialPermissionMode` in the Claude Code VS Code extension, which chooses the permission mode that new conversations start in. On extension v2.1.225 or later, VS Code reads this setting from user settings and ignores any workspace value, which explains why Priyanka's change did nothing.

Each person therefore sets `claudeCode.initialPermissionMode` to `plan` in their own user settings. Her colleague's case is different: in a WSL, SSH, or dev container window, the value belongs in VS Code's remote settings.